`results.jsonl` stores the row-level data of a run in eval hill-climbing, the loop that edits a Claude-powered app and rescores it on a fixed eval. It contains one JSON object per (case, rep) pair, where a rep is one repeat run of a case. Beside it sits `summary.json`, the header for that variant of the app. The pair is present in `baseline/` and is repeated in every round directory, such as `v1/` and `v2/`.